# An annotated schema for Claude Opus 5.5

The schema below goes with a structured outputs request to `claude-opus-5-5` on the Claude API. Version 5.5 is the top of the range called Claude 5.5 and earlier, which also includes Claude Mythos Preview.

```json
{
  "type": "object",
  "properties": {
    "name": { "type": "string" },
    "email": { "type": "string", "description": "Primary address" },
    "notes": { "type": "string" }
  },
  "required": ["name", "email"],
  "additionalProperties": false
}
```

**Why `notes` is last.** Claude Opus 5.5 writes properties in schema order. It can skip an optional one and can't return to it after writing a later property, so optional properties belong after required ones. The order given under Property ordering in Structured outputs schema rules is for models later than Claude 5.5. The Schema compilation section there has the same scope, apart from its 429 error, which every model shares.

**What is safe to edit.** The API compiles this schema into a cached grammar. Changing only the text "Primary address" leaves the cache valid, since edits confined to `description` fields don't invalidate it. Changing `notes` to another type is structural and does.

**What reuse buys.** Sending the same schema again is much faster than the first time. Caching is automatic and lasts 24 hours from the most recent use.

**If long `notes` values leave the JSON incomplete.** Read Anthropic's troubleshooting entry "The JSON is cut off" selectively. Three of its notes don't describe Claude Opus 5.5: leaving room for twice the output, output that the response doesn't return, and stopping before the limit. They concern later models only.